Finding relevant materials, and letting new work build on what was done before, both become easier when a project's materials are gathered together, according to Anthropic. The materials in question are the files that a user adds and the artifacts that Claude produces. Redesigned Claude projects in Claude Code collect them in what Anthropic calls the library, which is included alongside project memory.